Readers need both the right software and the right background to get through a notebook, so a Claude Cookbooks author is asked to state each kind. Version requirements such as python >= 3.11 or anthropic>=0.71 illustrate the software side, while working knowledge of Python and familiarity with RAG architecture illustrate the non-software side. Required Knowledge, Required Tools and Recommended are the three groups in the template for Prerequisites & Setup, as given by the cookbook-audit skill's style guide in anthropics/claude-cookbooks.